**My cache_control marker is at the end of the conversation, but I still get misses sometimes. Does Claude search the whole history for a match?**

No, the search is bounded. In Claude prompt caching, a breakpoint is a block that carries `cache_control`. From each breakpoint, the Claude API walks backward at most 20 positions looking for a cache entry written by an earlier request. This limit is called the 20-block lookback window.

When the previous entry sits further back than 20 positions, the breakpoint never reaches it, even though the entry exists and the prefix is unchanged. The miss is silent: the request goes through without any error. To diagnose it, count how many positions your latest turn added between the old cached block and the new marker.